**`user_profile_not_billable` with a cause only Anthropic can see**

`403 user_profile_not_billable` has a final cause in Claude Platform linked billing (beta), which bills Claude API requests to customer organizations: something only Anthropic can see. It fits when the customer shows as **Linked** and your request is correct. Check it last, after the credential, operator-only authentication and the customer's organization. Send the ID of a refused request to Anthropic support, or to your Anthropic account team if you have one. On `/v1/messages` the ID is in the `request-id` header, and on `/v1/chat/completions` it is in `x-request-id`.